A release engineer shipped a change twenty minutes before payments started failing, and colleagues are already suspecting his deploy. The fictional card-declines triage reference in Anthropic's `anthropics/oncall-kit` repository, a sample diagnosis guide for a made-up web shop, addresses this case in its second check, "Upstream status first." It says to check the payment processor's status feed before correlating declines with the team's own deploys. The reason given is that incidents can coincide with a deploy and be blamed on it wrongly; in the fiction, two past incidents were misattributed that way. The ordering was not in the first draft: the processor-status check was moved ahead of deploy correlation as the reference's one amendment, after a failed replay, dated 2026-06-02 in the example. Following it, he would open the processor's status feed first and compare deploy times afterwards.